Consider made-up figures for a Claude model: a recent peak of 300,000 tokens per minute and a step of 50,000. The organization can use up to 350,000 tokens in the next minute, and if that traffic succeeds, the new peak allows 400,000. The allowance keeps following successful usage upward until it meets the organization's rate limit and goes no higher. Real steps vary by model and can change. The Claude API calls this moving ceiling of recent peak plus one step the ramp limit.